**Q: What are the streaming calls for Claude message threads in Go, Java, and PHP, and where's the complete reply afterward?**

With the SDK helper for message threads (beta, header `message-threads-2026-08-12`), these three languages read the finished response from the thread object:

| SDK | Stream a turn | Finished response |
| --- | --- | --- |
| Go | `thread.SendStreaming(ctx, params)` | `thread.LastMessage()` |
| Java | `thread.sendStreaming(...)` | `thread.lastMessage()` |
| PHP | `$thread->sendStream(...)` | `$thread->lastMessage()` |

Read the stream to its end first, as the helper records the response at `message_stop`.

Don't use the last-message methods to detect a refused turn. After a refusal they return the response from the turn before, or nothing if the refused turn was the first one. The refusal shows up in the stream's events, so check for it there.